**Claude Cowork: sourcing insights to build a deck**

Claude Cowork can gather material from a user's connected tools and turn it into a presentation. It chases leads across scattered places such as Slack channels, Google Drive folders, email threads and local files. It then surfaces findings that no single one of them shows alone and builds the deck around the through-line that connects the evidence. Claude Academy lists this use case, titled "Source insights from your tools to build a deck," at about 15 minutes.